**I added a route for my inventory server to the tunnel's proxy config. Is saving the file enough?**

One action remains after saving: restart the proxy. In the Docker Compose quickstart setup for MCP tunnels on Claude Platform (research preview), bringing in your own MCP server takes three moves. First, add the server to `docker-compose.yaml`, or run it on the same Docker network. Second, give it an entry in `config/mcp-proxy.yaml` that maps a subdomain to its URL. The name and port below are examples:

```yaml
routes:
  echo: http://hello-mcp:9000
  inventory: http://inventory-mcp:9000
```

Third, run:

```bash
docker compose restart mcp-proxy
```

If your inventory server is neither in the Compose file nor on that network yet, complete the first move too.